**Q: The Agent Proxy egress check stops with "Set NODE: fix fe80::1". My address looks valid, so what's wrong?**

It lacks an interface suffix. `NODE` holds the node or host addresses that `egress-check.sh` expects the egress rule to block for a self-hosted Claude Code runner in a pod or container. (The self-hosted Agent Proxy is in public beta.) Each `fe80::` address must end with `%` and the pod's or container's interface name:

```bash
NODE='10.0.0.5 fd00::5 fe80::1%eth0 10250'
```

Two other mistakes cause the same stop with exit status 2. One is naming an interface that doesn't exist where the script runs. The other is adding a suffix to an address that isn't `fe80::`, such as `fd00::5%eth0`, because only `fe80::` addresses take one.